**Q: We have about forty engineers using Claude Code. Can I give all of them the same baseline instructions without touching every repo?**

Yes. Claude Code supports a centrally managed CLAUDE.md, which is a markdown file of persistent instructions that an organization deploys to its developers' machines. Once it is on a machine, it applies to every user of that machine, whichever repository they have open, so it suits company-wide guidance. It is the wrong place for anything specific to one codebase, such as that project's build commands or layout. Put that kind of guidance in a project CLAUDE.md and commit it to the repository. Treat the managed file as guidance for Claude, and use managed settings such as `permissions.deny` for rules that must be enforced.